In its Healthcare entry, the Frameworks Reference of the Market Researcher plugin's competitive-analysis skill lists two common axis pairs for a 2x2 matrix, a grid that two dimensions cut into four quadrants. Care setting is paired with payer mix, and technology enablement is paired with service breadth. The file is `references/frameworks.md`, and the Market Researcher agent plugin is part of Anthropic's GitHub repository anthropics/financial-services.